An inventory report for an agricultural-sensor company shows very old files in the Amazon S3 bucket that holds data from its Claude workspace. The developer expected everything to age out.

In customer-owned storage for Enterprise Frontier Safeguards (EFS, beta) on Claude Platform, some objects stay because no lifecycle rule in the setup files deletes them. They fall into three groups:

- **`slab/`:** Anthropic searches each day's objects for ones to delete for a limited number of days only, and whatever it hasn't deleted by then remains.
- **`slab-manifest/`:** Anthropic's software never deletes anything here, so the objects accumulate.
- **`media/`:** Interrupted or repeated writes can leave objects that Anthropic no longer tracks. They remain encrypted, and a monthly cleanup looks for them but can leave them behind.

While a workspace uses the bucket, the developer should leave these leftovers alone, or contact the Anthropic account team if they can't be kept.